A program manager at a charity waits a whole season each time she asks for a small software improvement. She wants a documented example of a nonprofit that shortened that wait. Anthropic's case study on Mid-Ohio Food Collective, Ohio's largest food bank, reports one. With Claude, the Food Collective ships new features across its FreshTrak platform from idea to production in 24 to 36 hours, down from two to three months. The shorter cycle still includes checks. Engineers brief Claude Tag in Slack, and it works through the codebase and opens a pull request, meaning a proposed code change for review. Nothing merges without a human engineer's approval, passing automated tests, and at least one round of Claude-assisted code review. The timing figure describes this one organization's results.